**Telling how a Claude Code session began from inside a hook**

A single hook script may need to act differently for a new session, a resumed one, a `/clear`, a compaction, or a fork. Claude Code supplies this information in the JSON passed to `SessionStart` hooks: the `source` field contains `"startup"`, `"resume"`, `"clear"`, `"compact"`, or `"fork"`, mirroring the matcher values. Alongside it and the common input fields, three optional fields can appear, namely `model`, `agent_type`, and `session_title`.